**Repositories that lose their shared approval rules**

A repository that gets all of its Claude Approvals rules from the organization's shared policy needs attention when that policy goes away. Ahead of time, look at how GitHub handles stale approvals there and stop requiring the **Claude Approvals** check. Once it has no rules, dismiss the approving reviews Claude left on its open pull requests. Repositories with their own policy files first need their `"@name"` and `org/<name>` references removed, except when moving to a config repository that defines the same name. These steps apply whenever you switch config repositories or turn off the organization policy.